**Claude Opus 5 and the models before it: reading rules for thinking blocks**

Claude Opus 5 reads two kinds of thinking blocks: its own, and those from the earlier group, meaning Claude Opus 4.8, Claude Sonnet 5, Claude Haiku 4.5, and prior Opus, Sonnet, and Haiku models. Members of that group are more limited and read only one another, so they can't use Opus 5's blocks. In the other direction there is no limit by model: blocks the group writes are read by every Claude model.